# Decision Guide: `developer` or `admin` for a Claude API Service Account

A service account is a named workload identity inside a Claude API organization. It is not a human user, and workload identity federation rules target it. When you create one with the beta endpoint `POST /v1/organizations/service_accounts`, the body parameter `organization_role` sets its org-level role, and it takes only `"admin"` or `"developer"`.

**You have no particular role in mind.** Leave `organization_role` out. The parameter is optional and falls back to `developer`, so these two bodies ask for the same role:

```json
{"name": "ci-deploy-bot"}
```

```json
{"name": "ci-deploy-bot", "organization_role": "developer"}
```

**The workload needs the organization's admin role.** Ask for it explicitly:

```json
{"name": "ci-deploy-bot", "organization_role": "admin"}
```

Plan for who sends this request. Creating an `admin`-role service account may call for an interactive credential, which is either a user OAuth token or a Console session. An unattended pipeline that holds neither may be unable to complete the step, so a person may have to perform it.

**You expect the token's scope to make up for a smaller role.** It does not. Even when a token has the `org:admin` scope, its reach is bounded by what the service account's roles permit. A `developer` account whose token carries `org:admin` is still held to what its roles allow. Decide the role from the operations that the workload has to perform, and treat the scope as a separate setting that cannot extend it.